**My teammate and I disagree. For reading a flagged message through the Claude Compliance API, she says Compliance Access Key, I say Console Admin API key. Who wins?**

Neither of you. Reading a flagged message takes an access token instead of a key.

The mix-up is understandable, because those two key types handle the rest of the Compliance API. The Compliance Access Key (`sk-ant-api01-...`) works with all endpoints except parts of the Safety Cases API, and the Console Admin API key (`sk-ant-admin01-...`) works with the Activity Feed and Safety Cases. For the flagged-message read, plan on an access token in place of either one.